Last month Samir saved a stronger model as Claude Code's second opinion. Since a list of permitted models was added to his settings, Claude has worked through long refactors without ever consulting it.

The list explains the silence. Samir's saved model is the Claude Code advisor, the second model that Claude consults at key moments. Claude Code doesn't invoke a saved advisor that an `availableModels` allowlist in the settings excludes, and his saved choice isn't on the new allowlist.

The fix is to pick an allowed model with the command below, which opens a picker of available advisor models in the terminal:

```
/advisor
```

His main model must also support the advisor. The feature is deprecated and turns off in January 2027, and Anthropic recommends choosing a single strong model with `/model` instead.